**A half-finished authorization server setup and a button to avoid**

An authorization server in Claude Tag becomes impossible to connect if its audience address gets connected as a gateway. The risk arises when setup stops right after **Register server**, leaving that address in the **Gateways** table, where it already uses one slot of the gateway limit. The safe way forward is to click **Connect an authorization server** once more, repeat the original **Token endpoint** and **Issuer URL** values, and tick the confirmation checkbox again. The action that causes the problem is **Add to bundle** on that row.